**Q: I'm designing a table to store the output of the connector requesters call. What fields does each record have?**

List Connector Request Requesters, in the beta Connectors API for Claude Enterprise organizations, returns a `data` array. Each entry stands for one request and has eight fields:

- `type`: always `connector_request_requester`
- `actor`: the member who asked, as a `user_actor`
- `created_at`: when they asked, as an RFC 3339 datetime string
- `directory_connector_id`: the connector's directory ID, prefixed `mcpd_`
- `resolution_id`: the decision that answered the request
- `resolved_at`: when it was decided
- `resolved_by`: who decided it
- `status`: `pending`, `approved` or `denied`

Allow nulls in the columns for `resolution_id`, `resolved_at` and `resolved_by`. Don't make the member unique per connector, because someone who asked again after a decision has an entry for each request.